The "Keep your personal account separate" checkbox is absent from the Claude Team upgrade flow for some accounts. Without it, the upgrade does not convert the existing organization; it creates a separate Team plan that has a new organization ID. Three cases are affected: subscriptions purchased via the Apple App Store, paused plans, and plans using unsupported currencies.